Sometimes a note touches on a variable but the passage cannot be read, has been redacted, or is ambiguous. The extraction then records no value, preserves the problem passage in `span`, and labels the reason:

```json
{"name": "...", "value": null, "span": "<the unclear text>", "null_reason": "mentioned_unclear"}
```

This differs from a variable the note never addresses, which gets `not_mentioned` instead. The rule belongs to Step 2 of clinical-note-extract, a skill in Anthropic's anthropics/healthcare GitHub repository.